**SAML response outside its validity period or with the wrong audience**

Two SAML problems can stop a Claude for Government sign-in immediately after the person authenticates at the identity provider: the response arrives outside its validity period, or it names an audience that is incorrect. The page the person sees may then say "Login timeout. Please sign in again." An administrator should inspect the clock on every identity provider server the agency operates and make the provider's audience setting match the tenant's **SP Entity ID / Audience**.